**How many recommendations claude-automation-recommender gives**

The output guidelines of `claude-automation-recommender`, a skill in Anthropic's claude-code-setup plugin, set two limits. By default, Claude is told to surface only the top 1-2 most valuable automations per category (hooks, subagents, skills, plugins, MCP servers), with the instruction "Don't overwhelm." When the user asks for one specific type, Claude is to focus on that type alone and provide more options, 3-5 recommendations.